A backend developer keeps a hotfix checkout at `../shop-hotfix` and has been quitting and restarting her session whenever she wants Claude to work there rather than on the main branch. Claude Code has a built-in tool for this move, `EnterWorktree`. Called without a path, it makes a new isolated git worktree and moves into it. When it's handed a `path`, it skips creation and enters a worktree that already exists, such as her hotfix checkout.

She can ask Claude to switch into that worktree. Because `../shop-hotfix` sits outside `.claude/worktrees/`, Claude Code stops and asks her to approve first. The reason is that entering relocates both the session's working directory and its write access, so her approval covers where Claude will be able to write files from then on.